An investor who follows manufacturing technology reads about a hackathon entry that predicts machine breakdowns and asks whether anyone in industry noticed it. According to Anthropic's June 15, 2026 article on the winners of the Built with Opus 4.7 hackathon, they did: after the results were announced, companies working on exactly the problem that ARIA addresses reached out about the project.

ARIA (Adaptive Runtime Intelligence), by Idriss Benguezzou and Adam Hnaien, won the Best Use of Claude Managed Agents prize. The problem it tackles is turning an experienced maintenance engineer's instincts into an affordable, fast-to-set-up system that continuously watches factory machines. An engineer uploads a manufacturer's PDF and answers four plain-language calibration questions, and the plant is profiled within 15 minutes.